**Q: I'm writing a mock for the Claude API call that gets an RBAC role by ID. What do realistic values look like for the ID, name, type and so on?**

Base your mock on the sample role for Get RBAC Role (`GET /v1/organizations/rbac_roles/{rbac_role_id}`, available to Claude Enterprise organizations only). Its ID starts with the prefix `rbac_role_`, its top-level `type` is `rbac_role`, its `display_name` is "Project Editor", and its `source` is an object with `type` set to `built_in`. This excerpt omits the timestamps:

```json
{
  "id": "rbac_role_016J8xVtKpDq3Wy9ZmN2hR4s",
  "display_name": "Project Editor",
  "source": {
    "type": "built_in"
  },
  "type": "rbac_role"
}
```

Keep the two `type` keys apart: the outer one holds `rbac_role`, and the one inside `source` holds `built_in`.